`compose-sandbox` is the environment that the quickstart stack creates on a self-hosted Claude Managed Agents server, while `default` is the one that the Helm charts create. A session needs the environment's ID, together with the ID of an agent. This command shows every environment's name next to its ID:

```bash
ant beta:environments list
```

If you run your own workers, which execute built-in tools such as `bash`, use the environment ID that the admin CLI printed when you set them up.